# Case study: a Claude agent that rebooks group travel

A tour operator built an agent on Claude Platform to rebook groups after schedule changes. The work touches three kinds of systems, and each called for a different feature.

The operator's own booking database was exposed through custom tools. Each one consists of a name, a description and an input schema, for example a tool that looks up a group's passengers. Claude does not execute these tools. It asks for a call, the operator's code runs it, and the result is returned to Claude. Because of parallel tool use, Claude can ask for several calls in one response, such as the passenger list, the hotel dates and the coach schedule together.

A ferry company could be reached only through its website. That job went to the browser use tool, which lets Claude navigate, read and interact with webpages in the operator's own browser environment. An old ticketing program, by contrast, runs as a desktop application, so it needed the computer use tool, which gives Claude screenshot, mouse and keyboard control of a desktop environment.

The team works in TypeScript and used the browser and computer use SDK toolsets, which are classes in the Anthropic Python and TypeScript SDKs. They connect either tool to a browser or desktop. The operator had to supply that browser and that desktop itself.

Most rebooking steps are routine, but a few require weighing trade-offs across a whole itinerary. For those the design includes the advisor tool: a faster executor model carries out the generation and can consult a more capable advisor model partway through, either to obtain a plan or to correct its course.